**Decision guide: automatic caching, explicit breakpoints and cache duration**

A cache breakpoint marks the end of the prompt prefix that Claude's prompt caching stores. On the Messages API, a developer makes two choices: who places the breakpoint, and how long the entry lives.

*Is the workload a multi-turn conversation?* Begin with automatic caching, which takes a single `cache_control` field at the top level of the request and manages breakpoints itself. Conversational agents gain lower cost and latency over long exchanges, most of all when they carry long instructions or uploaded documents.

*Do parts of the prompt change at different rates?* Use explicit breakpoints, set with `cache_control` on individual content blocks. They divide the prompt into separate cacheable prefix sections.

*Does the work run as a chain of calls?* Agentic tool use fits caching well, because each tool call or iterative code change typically takes a new API call. Coding assistants benefit too: keeping the relevant sections of a code base, or a summary of it, in the prompt improves auto-complete and code base Q&A.

*Is five minutes too short?* The default lifetime is 5 minutes. A 1-hour duration costs extra and is offered on every platform that supports prompt caching. It is requested with `ttl`:

```json
"cache_control": {
  "type": "ephemeral",
  "ttl": "1h"
}
```

Whichever options are chosen, put stable and reusable material (system instructions, background information, large contexts, frequent tool definitions) at the start of the prompt. Review cache hit rates regularly and revise the choices when the numbers call for it.